**Branching off an existing Claude Code session**

To take the work in a Claude Code session in another direction, you can fork it. The method depends on where you are. If the session is already open in front of you, type the slash command:

```
/branch
```

If you are at the shell, resume the session by its ID and add the fork flag: `claude --resume <session-id> --fork-session`.